Long research sessions in a genealogy app fill the conversation with old record lookups, and the Java developer has been trimming them by hand before each call to Claude.

Context editing on the Claude API addresses this. It is a beta feature, so in the Java SDK it goes through `client.beta().messages()` and is configured with `.contextManagement(BetaContextManagementConfig.builder()...)`. The types for that endpoint are in `com.anthropic.models.beta.messages`:

```java
import com.anthropic.models.beta.messages.MessageCreateParams;
import com.anthropic.models.beta.messages.BetaMessage;
import com.anthropic.models.beta.messages.BetaStopReason;
import com.anthropic.models.beta.messages.BetaContextManagementConfig;
```

That package also holds `BetaMcpToolset`, `BetaRequestMcpServerUrlDefinition` and the `BetaTool*` classes.

Most of these names start with `Beta`, but `MessageCreateParams` does not. A class of the same name exists in the non-beta package `com.anthropic.models.messages`, so the genealogy app must change that import when it moves to `client.beta().messages()`.